**Grouping Claude Code commands by origin**

To break down command usage in Claude Code's OpenTelemetry data by where each command comes from, group on an attribute with three possible values: `builtin`, `custom`, and `mcp`. Expect plugin-provided commands to land in the `custom` group, because this attribute does not list plugins separately. The attribute is `command_source`, found on `claude_code.user_prompt` events when a command is present.